**Sharing a trial install with a teammate**

A developer prototyping a real-estate listing agent brings up self-hosted Claude Managed Agents with the Docker Compose stack. It answers on her workstation, and she wants a colleague's laptop to call it too.

The stack publishes port 8400, where the server takes API requests, on the Docker host's loopback address, `127.0.0.1`. To publish it on another address, she sets `CMA_PUBLISH_ADDRESS` in `.env`. With a made-up address for her workstation:

```
CMA_PUBLISH_ADDRESS=192.168.1.20
```

If the colleague could already connect before this change, she should check her Docker version. Under some Docker Engine releases earlier than 28.3.3, machines on the host's local network can reach a port that is published on loopback. Run Docker Engine 28.3.3 or later for this stack, including when the port is meant to stay on loopback.